A support engineer sees one client's requests failing during a slowdown and is ready to blame that client's traffic. She wonders whether something outside her view could be responsible.

NavigateAI, which builds AI copilots for construction field teams, faced a case like this. Mike Chen, its head of engineering, called it the company's biggest "wow!" moment with Claude Tag, the product that adds @Claude to Slack channels. His account appears in Anthropic's "The Claude Tag guide for startups" (November 13, 2026).

The team was debugging a load issue that seemed to be caused by a customer, since that customer's calls were failing. Chen said a normal human response would be to continue chasing down that customer. Because Claude had access to so many other data sources, he said, it found that the cause was an uninstrumented internal cron job (a scheduled task) running at the same time.